Before a choir rehearsal, the director needs two packets. One takes scattered pages from a single songbook PDF, and the other draws a few pages from each of three different files. The pdf skill's REFERENCE.md in Anthropic's anthropics/skills repository handles both with the `--pages` option of qpdf, a command-line PDF tool.

For complex page ranges from one file, it gives:

```bash
qpdf input.pdf --pages input.pdf 1,3-5,8,10-end -- extracted.pdf
```

The range `1,3-5,8,10-end` mixes single pages with spans, and the result goes to `extracted.pdf`.

For merging selected pages from several PDFs, it gives:

```bash
qpdf --empty --pages doc1.pdf 1-3 doc2.pdf 5-7 doc3.pdf 2,4 -- combined.pdf
```

Each file name is followed by its own range: pages 1-3 of `doc1.pdf`, pages 5-7 of `doc2.pdf`, and pages 2 and 4 of `doc3.pdf`. In both commands, `--` comes between the page list and the output file.